**Opting in to the Managed Agents beta over HTTP and through the SDK**

An API key and a version header are not enough for a raw HTTP call that creates an agent, an environment, a session, a vault or a deployment in Claude Managed Agents. Such a request must also opt in to the beta. SDK users have nothing to set by hand: calls through `client.beta.agents`, `client.beta.environments`, `client.beta.sessions`, `client.beta.vaults`, `client.beta.deployments` and `client.beta.deployment_runs` (Python spelling) get the header attached for them. Developers who build these requests directly send it themselves:

```
anthropic-beta: managed-agents-2026-04-01
```